**Q: Why would one PagerDuty API token be unable to update incidents while another one can't even see some of our data?**

The type of token can explain both. The PagerDuty API reference in the claude-tag-plugins `pagerduty-api` skill says that read-only account tokens cannot mutate anything, so calls that create, update or delete will not work with one. User tokens behave differently: they inherit the role of the user they belong to. The reference's example is the Limited User role. A Limited User can only see what their teams own, and that user's token has the same restricted view. Check whether the first token is a read-only account token and which role the owner of the second token holds.